To use any feature of the Zoom Meeting SDK for Windows, a C++ program first obtains the singleton controller with `meetingService->Get[Feature]Controller()`, where `[Feature]` stands in for the feature's name. Next it defines an event listener, written as `class MyListener : public I[Feature]Event { ... }`. Last, it registers that listener through `controller->SetEvent(listener)` and goes on to call the controller's methods. The Zoom plugin's `zoom-meeting-sdk-windows` skill calls this sequence the "universal 3-step pattern".